The Rootly MCP server, which gives AI agents access to the Rootly incident management platform, offers two tool profiles, called full and slim. It also has a read-only mode, which is optional. The Claude marketplace listing for the Rootly connector says that this read-only mode is meant for analytics-focused teams, and it names the mode alongside the two profiles as something the server supports.